Working on a large codebase without losing progress, in Anthropic's coding example of September 29, 2025, comes from treating two kinds of information differently. Old file reads and test results get cleared from the agent's context window. Debugging insights and architectural decisions get preserved. On the Claude Developer Platform, context editing does the clearing and the memory tool does the preserving, and Anthropic refers to the two together as context management.